Three extensions go into the new certificate authority (CA) for a Claude Enterprise MCP tunnel whose supplied CA and key you are replacing: `basicConstraints=critical,CA:TRUE,pathlen:0`, `keyUsage=critical,keyCertSign,cRLSign` and `subjectKeyIdentifier=hash`. The certificate lasts 1825 days and belongs to one tunnel, which keeps your company CA out of the deployment. Start from a directory that is new and empty, and pass the settings inline to `openssl req -x509`:

```bash
(umask 077; openssl req -x509 -newkey ec -pkeyopt ec_paramgen_curve:secp384r1 \
  -pkeyopt ec_param_enc:named_curve -nodes -sha384 -days 1825 -keyout ca.key -out ca.crt \
  -config <(printf '%s\n' '[req]' prompt=no distinguished_name=dn x509_extensions=ca \
    '[dn]' 'CN=MCP Tunnel CA' '[ca]' basicConstraints=critical,CA:TRUE,pathlen:0 \
    keyUsage=critical,keyCertSign,cRLSign subjectKeyIdentifier=hash))
```